**`citations` on `search_result` blocks is all-or-nothing**

Although the `citations` setting is written on each Claude API `search_result` block individually, it has to agree across the whole request. Either every search result has citations enabled, or every one has them disabled. A request in which some blocks are on and others are off results in an error. The scope is the request, so search results sent directly in user messages and search results returned inside tool results must match each other. Citations are disabled by default and are turned on with `"citations": {"enabled": true}`.